A running club's app has Claude execute code that parses race results and saves pace charts. A long job stopped partway, and the developer wants the follow-up request to carry on with the charts already saved instead of losing them.

The job stopped with `pause_turn`, the Claude Messages API stop reason for a server-tool loop that reached its iteration limit. When such a response includes a `container`, the continuation request should send that container's ID back so that the turn keeps its files. This is the container reuse of the code execution tool.

The ID is an addition to the normal continuation: the earlier messages, the paused `content` unchanged as an `assistant` message, the same `tools`, and no user message at the end. A request that enables Resumable Messages (beta) continues the paused turn with its resumption token instead of these steps.